An infrastructure engineer operates her company's LLM gateway, which relays Claude Code requests to Anthropic. She configured it to pass along only a short list of headers. Some developers use the gateway while staying on their own claude.ai subscriptions, and she needs to know which headers that group depends on.

Those developers have set `ANTHROPIC_BASE_URL`, the variable that points Claude Code at a gateway, without a gateway credential or company sign-in. In that setup the saved claude.ai login remains the active credential, even though requests travel through the gateway.

A gateway that passes this subscription traffic on to Anthropic has to forward two things:

- the `Authorization` header
- the OAuth capability in the `anthropic-beta` header

She should check that her forwarding rules keep both. Usage limits and billing for these requests follow each developer's claude.ai subscription.